**How do I watch what a Managed Agents session is doing in real time from TypeScript?**

Claude Managed Agents streams a session's events over server-sent events (SSE). With the TypeScript SDK (`@anthropic-ai/sdk`), await `client.beta.sessions.events.stream(session.id)` to get the stream, then loop over it with `for await`. Every event has a `type`, so a `switch` on `event.type` is the natural way to route them. The method lives under the SDK's `beta` namespace.

```typescript
import Anthropic from "@anthropic-ai/sdk";
const client = new Anthropic();

// session comes from client.beta.sessions.create(...)
const stream = await client.beta.sessions.events.stream(session.id);
for await (const event of stream) {
  switch (event.type) {
    case "agent.message":
      // the agent's output
      break;
    case "session.status_idle":
      // inspect event.stop_reason
      break;
  }
}
```

Other types to handle include `agent.tool_use`, `agent.mcp_tool_use`, `agent.custom_tool_use` and `session.status_terminated`.